**What do we lose by moving to unified Claude?**

*Before our Team plan gets Chat and Cowork unified turned on, I want the list of what changes.*

Five features work differently or aren't available in the unified Claude experience, where chat and Claude Cowork share one conversation:

- **Add from GitHub** is not supported.
- **Branching** a conversation from an earlier point is not available.
- **Incognito chats** keep working, but Claude can't create files or run code in them.
- **Search** covers chats and new conversations and excludes older Cowork tasks. Those remain findable by name in **Recents**, or in **Library** with the new look.
- **Dispatch** has been retired.

Apart from these limits, Cowork's features are available from any conversation, and existing connectors, skills, artifacts, and files carry over.